**How much fits in one Salesforce call?**

Up to 200 records can be handled in a single call through Composite Collections at `/composite/sobjects`. When the aim is to combine separate operations, the cap is 25 subrequests, and no more than 5 of the 25 can be queries or sObject-collections subrequests. That second pair of limits applies to the Composite request, `POST /composite`, according to the Salesforce REST API reference in the salesforce-api skill of anthropics/claude-tag-plugins.